The plugin version in Anthropic's Claude for Legal repository gets bumped whenever a contributor makes a material change. The contributing guide assigns the size of the bump by type of change:

- A patch bump is for behavior additions.
- A minor bump is for new skills or new required inputs.

This rule appears among the workflow notes in `CONTRIBUTING.md`.